No arguments have to be filled in to turn on async tools for a Claude Managed Agents (beta) session from Java. The session request takes an object built straight from an untouched builder, and `.asyncTools(...)` on the `SessionCreateParams` builder receives it. That object's type is `BetaManagedAgentsSessionAsyncToolsEnabledParams`, found in the `com.anthropic.models.beta.sessions` package. The `agent` and `environment` below were created beforehand.

```java
var asyncTools = BetaManagedAgentsSessionAsyncToolsEnabledParams.builder().build();

var session = client.beta().sessions().create(SessionCreateParams.builder()
    .agent(agent.id())
    .environmentId(environment.id())
    .asyncTools(asyncTools)
    .build());
```